**`request_counts` on a Batch API batch**

`request_counts` counts how many requests in a Batch API batch ended each way, which reveals when a run came back short. Read it before scoring an eval of Claude's answers. One reason for missing results is expiry: a batch not done within 24 hours expires. An expired request costs nothing, but it has no answer to score.